**"Fast mode requires usage credits" despite unused plan allowance**

A subscriber with plenty of included usage remaining can still run `/fast` in Claude Code and see "Fast mode requires usage credits". Leftover plan usage doesn't help, because fast mode is not paid from it. On every subscription tier that offers the feature (Pro, Max, Ultra, Team, and Enterprise), the charge goes straight to the mechanism for billing past a plan's allowance. That mechanism is usage credits, and the account must have them turned on first.